**The `Accept` header on MCP Streamable HTTP**

The `Accept` header tells a Model Context Protocol (MCP) server which content types the client supports. On Streamable HTTP, revision 2026-07-28, the client MUST list both `application/json` and `text/event-stream` in it:

```
Accept: application/json, text/event-stream
```

The client MUST also include the request metadata headers on each POST to the MCP endpoint. One exception exists: this revision does not define header requirements for POSTs that carry a JSON-RPC notification.